**Q: `api` or `read_api` for the Claude Tag GitLab token?**

Pick according to whether Claude should write to GitLab. The `api` scope on the personal access token grants read and write, and Claude needs it to create and update issues, post comments, and act on pipelines. The `read_api` scope is read-only. Use it instead of `api` when you want Claude to browse and answer questions but never write anything. A team that only asks Claude about code and open issues can choose `read_api`, while a team that wants review comments on merge requests needs `api`. The account's GitLab role must also allow the calls you expect.